# How to keep more user checkpoints in Code sessions

These steps are for an administrator of Claude Desktop on 3P who wants Code sessions to wait for the user more often.

1. **End saved MCP approvals.** Set `mcpPersistentAlwaysAllowEnabled` to `false`. Users see **Allow for this session** instead of **Always allow**, and the answer isn't saved to Claude Code's settings files. Then remove old allow rules from those files and review hooks, because both keep allowing tools. Claude Desktop ignores user-saved rules only for the built-in Microsoft 365 connector's write tools, and a hook can allow even those.

2. **Prompt on specific commands.** In `builtinToolPolicy`, set an argument-scoped rule such as `Bash(curl *)` to `"ask"`. Each such rule produces a `permissions.ask` rule.

3. **Tighten the surroundings.** `blockReadsOutsideWorkingDirectories` produces Claude Code's `permissions.blockReadsOutsideWorkingDirectories`. Setting `userPluginMarketplacesEnabled` to `false` produces a `strictKnownMarketplaces` allowlist.

4. **Change the default for unattended restarts.** In Claude Desktop 20.10192.0 or later, a local or SSH session that the token budget stopped can continue by itself in the next window. Set `autoContinueAtUsageLimit` to `false` in Claude Code managed settings on users' devices, and the **Auto-continue when limits reset** checkbox starts out cleared for everyone. A user can also clear it on the card that reports the limit, which holds for all of that user's Code sessions on the device until it is selected again.

5. **Look for a competing policy.** The keys in steps 2 and 3 are applied as managed policy: the app translates them into Claude Code managed settings and supplies them to the session. They outrank user and project settings, but a separate Claude Code policy that you have deployed can replace them.